**Q: How does the Zoom plugin's billing guide total up Video SDK usage since January, and what comes back?**

The minutes-calculation guide in the partner-built Zoom plugin (anthropics/knowledge-work-plugins) uses `getYTDUsage()` for year-to-date (YTD) Zoom Video SDK usage. It calls `calculateMonthlyUsage(year, month)` for January through the current month and awaits the calls in parallel with `Promise.all`.

```javascript
for (let month = 1; month <= currentMonth; month++) {
  monthPromises.push(calculateMonthlyUsage(year, month));
}
const monthlyResults = await Promise.all(monthPromises);
```

It then sums sessions and participant-minutes, meaning each participant's session duration added together. The returned object holds `ytdTotals` (sessions, participant-minutes and an estimated cost based on example rates), a `monthlyBreakdown`, month-over-month `growthRates` and `averageMonthlyUsage`, along with `year` and `asOfDate`.